InfoTrack's plugin for Claude, listed in the Claude marketplace for Australian legal, property and compliance searches, includes three bankruptcy tools:

```
bankruptcy_name_search
bankruptcy_extract_record
bankruptcy_mcp__get_bankruptcy_context
```

Their naming is not uniform. Two of the names begin with the plain word `bankruptcy_`, and only the third carries the longer prefix `bankruptcy_mcp__`, which ends in a double underscore.